**Q: Do I have to promote someone above Developer in the Claude Console just so they can look at the Cost page?**

Not since June 23, 2025. On that date, users with the Developer role in the Console gained access to the Cost page. Before then, the role was narrower: a Developer could open the Usage page but not the Cost page, which may be where the idea of needing a different role came from. After the change, the Developer role covered both pages, Usage and Cost.